When a teacher wants a lesson built from scratch and also asks for tiered, leveled or differentiated materials, only one skill is needed. The request counts as a single planning request, and `k12-lesson-differentiation` should not be invoked on top of it. The leveled materials are made within the lesson package by `k12-lesson-plan-creation`, a skill in Anthropic's anthropics/k12-teacher-skills repository on GitHub.